**Confirming that Claude picked up your workflow**

Whether Claude recognized that a request matches a workflow you taught it shows up in the steps it took, where one step loads the relevant skill. Give Claude a task the skill was meant for, find that step, and compare the result with what you wanted. Problems are fixed by telling Claude which changes to make and trying again. This loop is how a freshly created Claude skill is tested and refined.